**I put a try/catch around `mcp.callTool` to handle tools that fail, and it never fires. What am I missing?**

In the MCP Kotlin client, a failing tool does not cause `callTool` to throw. The tool answers with a `CallToolResult` that has `isError` set, so check that flag. The Kotlin MCP client tutorial (protocol version 2025-11-25) copies it onto the `ToolResultBlockParam`, the Anthropic SDK object that carries a tool's output back to Claude:

```kotlin
ToolResultBlockParam.builder()
    .toolUseId(toolUse.id())
    .content(result.content.filterIsInstance<TextContent>().joinToString("\n") { it.text })
    .apply { if (result.isError == true) isError(true) }
    .build()
```

Here `result` is what `callTool` returned. With the flag passed along, the tutorial's model, `claude-haiku-5-5`, can read the error message and try something else.